**I keep mixing up the argument order in the Python SDK's Claude Tag `domains` methods. Does the Bundle ID always go first?**

Not always. Under `client.beta.organization.claude_tag.bundles.domains`, `create` and `list` take the Bundle's `capp_` ID as the first positional argument. `retrieve` reads a single domain entry (an allow or block rule for hosts), so the entry's `apr_` ID is positional and the Bundle ID moves to the `bundle_id` keyword:

```python
client = anthropic.Anthropic()

domains = client.beta.organization.claude_tag.bundles.domains.list(
    "capp_011CZkZjLP1cWxj5EtMmdgbq"
)

domain = client.beta.organization.claude_tag.bundles.domains.retrieve(
    "apr_01Tk7mWb4XcQ9dF2yLs8Vn3e",
    bundle_id="capp_011CZkZjLP1cWxj5EtMmdgbq",
)
```

Both reads need an Enterprise Admin API key with the `read:claude_tag` scope. These methods belong to the Claude Tag API, a beta for Claude Enterprise organizations only.